Updating `budget` on a Claude Managed Agents session releases it from a pause at its spending cap. Two forms of update work. One sets a value above the list cost that the session has consumed so far. The other removes the budget entirely:

```json
"budget": null
```

After the platform accepts either update, the paused work picks up again on its own, so the client sends no follow-up message. Events have no such effect: nothing posted to `POST /v1/sessions/{id}/events` resumes a session that is idle with `stop_reason: budget_reached`.